**BigQuery connection (Claude Tag)**

The BigQuery connection is Claude Tag's stored-key alternative to a Google Cloud identity connection. It covers one Google service, BigQuery. A Google Cloud identity connection works differently: Claude exchanges a short-lived identity token at a workload identity pool you create, calls Google Cloud APIs with the result, and has no service account key stored.